**Q: New to multi-agent design. What does a Claude "orchestrator" do, and what makes it expensive?**

In the orchestrator strategy, the frontier model runs the loop itself. It plans the job, dispatches the bulk work to other models, and synthesizes what comes back.

It fits work that fans out across genuinely independent files, documents, or cases, especially when the total is larger than one context window. Checking each file of a large codebase separately for defects has that shape; a chain where each step depends on the last does not.

The frontier model's share of the cost scales with how hard the pieces are to coordinate. In Claude Managed Agents, you build one with multiagent orchestration, configuring an orchestrator agent and its subagents, each with its own model.